# Briefing for a general counsel: what the board-minutes skill relies on

**What it does.** The board-minutes skill ships in the corporate-legal plugin of Anthropic's claude-for-legal GitHub repository. It produces draft minutes of board or committee meetings in the company's house format, which it learns from the company's seed minutes. It detects upcoming meetings from the calendar, requests the agenda and any slides or pre-read materials, and handles written consents in lieu of meetings.

**Company settings.** These come from the `## Board & Secretary` heading of `~/.claude/plugins/config/claude-for-legal/corporate-legal/CLAUDE.md`. That heading supplies the board composition and committees, the purposes and limits of written consents, the choice among long-form narrative, action minutes and hybrid formats, and a template extracted from seed documents with its structure, resolution language and header format.

**Matter files.** Where matter workspaces, which keep files by matter, are enabled, the active matter's `matter.md` provides context and overrides. Outputs go to `~/.claude/plugins/config/claude-for-legal/corporate-legal/matters/<matter-slug>/`. Reading a different matter's files is forbidden unless `Cross-matter context` is `on`.

**Governing documents and state law.** For the quorum requirement, Claude is directed to the charter and bylaws. A silent charter sends it to the applicable state corporate law to research the default rule for the entity type. The drafting notes record the source and pinpoint that were confirmed.

**Outside counsel.** A missing quorum halts the work before drafting. Claude is to flag it, produce no minutes implying that a valid meeting occurred, and surface the question to outside counsel. According to the skill, whether the remedy is ratification, re-meeting, written consent or something else depends on the state of incorporation and the nature of the action.